# Worked example: following one event through two verification runs

An organization with UUID `25f6429a-3293-49bf-afed-cb312911554b` verifies its Access Transparency transparency log (beta) on its own servers. Responses from the Claude Platform Compliance API count as untrusted until they match the origin `axt.anthropic.com/25f6429a-3293-49bf-afed-cb312911554b` and the checkpoint (the signed tree size and root hash) saved last time.

**Growth.** Suppose the saved tree size is 10 and the new checkpoint, with origin and signatures checked, says 20. The verifier needs a valid RFC 9162 consistency proof from size 10 and its root to size 20 and its root. A size of 10 would demand identical roots, and 9 would fail.

**Inclusion.** The Activity Feed serves a new event with `transparency_log_leaf_index` 17 and no optional field, so both leaf versions are rebuilt. In Python:

```python
import base64
import hashlib

canonical = b'{"accessed_at":"2025-07-08T18:39:58Z","accessor_department":"Trust & Safety","actor":{"email_address":null,"type":"anthropic_actor"},"created_at":"2025-07-08T18:40:00Z","id":"activity_01GPXmAhizavrUuoXNn3tzeA","organization_id":"org_015gtSHLz269eTwgrH8NX5yk","organization_uuid":"25f6429a-3293-49bf-afed-cb312911554b","reason_code":"safety_review","resource_details":{"id":"msg_01HXAMPLE12345678","parent":null,"type":"message"},"type":"anthropic_access","workspace_id":"wrkspc_01PaGUP2rbg1XDh7Z9W1CEpd"}'

for version in (b"\x01", b"\x02"):
    digest = hashlib.sha256(b"\x00" + version + canonical).digest()
    print(base64.b64encode(digest).decode())
# 6ro7vTcFq+sYDZiiGvZaFetUIoMSLig3DGDrCKK1HFU=
# 1iKC1LbEakcNTfp8OwW4LtItQu4+/K/pzaDDLVIA5XE=
```

The verifier fetches the inclusion proof and climbs the audit path from each hash at index 17. Reaching the checkpoint's root from either one verifies the event. Missing it from both shows that the log committed something other than what was served.

**The next run.** If the feed returns this event again, it must still carry index 17 and yield the same leaf bytes. A changed or vanished index breaks the rule. So does any event that newly arrives unindexed while the organization is enrolled. The unindexed events from the first run are pre-log history.